In the `audit-support` skill of Anthropic's finance plugin, the category of entity-level controls covers broad controls that operate at the organizational level and affect multiple processes. Among the examples it names are fraud risk assessment and anti-fraud programs, a whistleblower or ethics hotline, and management monitoring of control effectiveness. The skill, found in the `anthropics/knowledge-work-plugins` repository, presents this category as one of its common control types for SOX 404 compliance.